**Q: We have a monorepo with a `.claude/agents/` folder at the root and another inside a package. I assumed Claude Code reads only the root one. Is that right?**

No, the package folder can be read too. Claude Code finds project subagents by starting at your current working directory and walking up, scanning every `.claude/agents/` directory between there and the repository root. When you work inside the package, both its folder and the root folder are scanned.

If more than one of those nested directories defines a subagent with the same `name`, Claude Code uses the definition closest to the working directory. Working from inside the package, its `code-reviewer` definition would therefore be chosen over a `code-reviewer` defined at the repository root.